On his first week at a bank's software group, Liam ran Claude Code on the office network and hit a connection failure tied to certificates. The network used a corporate certificate authority (CA) that his setup did not trust. Claude Code 2.1.273 (September 15, 2026) improved the in-session SSL certificate and proxy connection errors so that they named the error code and what to fix. For an untrusted corporate CA, the fix they named was the `NODE_EXTRA_CA_CERTS` environment variable. With 2.1.273, Liam could read the error code in the message, pass it to his IT team if needed, and set `NODE_EXTRA_CA_CERTS` as the error advised.